A self-hosted worker for Claude Managed Agents, the process that claims sessions from a `self_hosted` environment's queue and runs the agent's tool calls on your infrastructure, can be built on any sandboxing platform. Several providers, such as Cloudflare, Daytona, and Modal, publish guides for their own platforms, but that list does not limit where a worker may run. Self-hosted sandboxes are a beta feature.